Priya has finished a Model Context Protocol (MCP) server that looks up tide tables, and she wants it listed publicly. She typed `tides` as its name and expected to upload it right away.

The official MCP Registry requires her to authenticate before she can publish. The method she picks determines the namespace of the server's name in `server.json`, so she should choose the method first and write the name afterwards.

| Authentication | Name format |
| - | - |
| GitHub-based | `io.github.username/*` or `io.github.orgname/*` |
| Domain-based | `com.example.*/*` |

Priya owns no domain, so she logs in with GitHub through the `mcp-publisher` CLI tool and names the server under her username. She also plans for change: the MCP Registry is currently in preview, and breaking changes or data resets may occur before general availability.